Nadia rebuilt her plugin's zip on Friday and uploaded it to the same address. By Monday, users report that Claude Code rejects it with `Plugin archive integrity check failed`. Her marketplace entry, the plugin's listing in the catalog, uses an `archive` source with a `sha256` pin, and the downloaded file no longer matches that digest.

As the publisher, she fixes it in order. First she confirms that the URL serves the file she intended, since one possible cause is the URL serving a different file. Then she recomputes the digest:

```bash
shasum -a 256 my-plugin.zip
```

In PowerShell the equivalent is:

```powershell
Get-FileHash -Algorithm SHA256 my-plugin.zip
```

Finally she updates the `sha256` value in the marketplace entry. Users pick up the corrected entry by running `/plugin marketplace update <name>` and retrying the install.